An operations manager at a small logistics firm has connected Claude.ai to a server built by an outside vendor, and a colleague tells her that the vendor's software has a security weakness. Her question is who should receive the report. The connection uses MCP (Model Context Protocol), so she checks the security policy of the anthropics/claude-ai-mcp GitHub repository, which covers MCP integration in Claude.ai. Under "Out of Scope", the policy lists "Issues with third-party MCP servers (report to the server maintainer)". Because the weakness lies in the vendor's server, she sends it to whoever maintains that server. A vulnerability in Claude.ai's own MCP Connector would be a different case, as the policy names that among the issues that should be reported to Anthropic.